The MCP tunnel releases page is where you get the chart version and the three digests for a Claude Enterprise tunnel release: one each for the Helm chart, `tunnel-gateway`, and `tunnel-client`. Each digest starts with `sha256:`. Don't take these values from the registry, because older signed releases also pass the signature check. The page also gives the new value for cosign's `--certificate-identity-regexp` flag if the signing identity changes.